The check `if (!entry.downloadable().orElse(false)) continue;` filters a loop over a Managed Agents session's beta file list in the Anthropic Java SDK. It skips any entry not marked downloadable, and `orElse(false)` treats a missing value the same way. The filter is there because a list scoped to a session includes the files you mounted into it along with the session's output files.

```java
var page = client.beta().files().list(FileListParams.builder()
    .scopeId(session.id())
    .addBeta("managed-agents-2026-04-01")
    .build());
for (var entry : page.autoPager()) {
    if (!entry.downloadable().orElse(false)) continue;
    System.out.println(entry.id() + " " + entry.filename());
}
```